**Q: I ran `claude plugin test` in an empty folder and it said `hooks modules are turned off here`. Is my Claude Code install corrupted? Should I reinstall?**

That message points to configuration rather than a damaged install. When the output of `claude plugin test` includes `hooks modules are turned off here`, a setting is blocking your Claude Code mods. It has two possible causes: `disableAllHooks` in your own settings, or your organization's policy.

Look through your own settings for `disableAllHooks` first. If it isn't there, the remaining explanation is the organization's policy. For comparison, running the same command from a directory without a mod prints `no hooks module to load` when mods are able to load.